# Choosing how people join a Claude Team or Enterprise organization

An AI use policy that says "use our account, not personal ones" is empty for anyone who was never invited. Plan to invite every staff member you have a seat for, including those who didn't ask. First look up Total seats under Organization settings > Organization and access, because an invitation occupies a seat from the moment it is sent.

The ways of joining behave differently when purchased seats run out.

| Route | Where or how | Availability | Effect on seats |
|---|---|---|---|
| Email invitation | Organization settings > Members | Team and Enterprise | Every pending invitation uses one purchased seat |
| Invite link | Organization settings > Organization and access | On by default on Team, off by default on Enterprise, unavailable with SSO | After purchased seats are used, each new joiner can add a paid seat automatically |
| Organization discovery | Staff on your email domain are prompted to join when they sign up | Team and Enterprise | After purchased seats are used, each new joiner can add a paid seat automatically |

**You must stay within the seats you bought.** Invite by email. The link and discovery can both add paid seats once the count is reached.

**Your organization uses SSO.** The invite link isn't an option.

**You are on Team and never touched the link setting.** Expect it to be on, since that is the default, and keep its effect on paid seats in mind.

**You aren't sure how to add seats.** The purchase and manage seats articles cover Team and Enterprise, and Enterprise admins can also ask their Anthropic contact.